**Q: My support bot sends our whole returns policy (about 3,000 tokens) to Claude with every customer question, and the question itself is maybe a dozen tokens. That feels wasteful. Is there a way to stop paying full price for the same text over and over?**

Yes. The Claude API has a feature called prompt caching, built for long text that goes out with every request. Put the policy at the start of the request, before the customer's question, and mark where the policy ends by adding a `cache_control` field to that block. Later requests that begin with the same text can read it from the cache. Those requests are quicker to process, and you pay a fraction of the normal price for the cached tokens.